Company Overview and Industry & Market are parts II and III of the investment committee memo format in the ic-memo skill from anthropics/financial-services, Anthropic's GitHub repository. Company Overview takes 1-2 pages and covers the business description and products/services, the customer base and go-to-market, competitive positioning and the management team. Industry & Market takes 1 page and covers market size and growth, the competitive landscape, secular trends or tailwinds, and the regulatory environment.